**We'd like to push our Zoom Video SDK session out to a streaming platform from our Linux app. I think the SDK does this over RTMP, is that correct, and what do I pass in?**

That's correct. The Zoom plugin's singleton-hierarchy guide in anthropics/knowledge-work-plugins lists RTMP live streaming as the job of the Live Stream Helper, `IZoomVideoSDKLiveStreamHelper`. First confirm that `canStartLiveStream()` returns `ZoomVideoSDKErrors_Success`, then pass three values to `startLiveStream()`: the RTMP URL, the stream key and the broadcast URL.

```cpp
IZoomVideoSDKLiveStreamHelper* stream = video_sdk_obj->getLiveStreamHelper();

ZoomVideoSDKErrors canStream = stream->canStartLiveStream();
if (canStream == ZoomVideoSDKErrors_Success) {
    stream->startLiveStream("rtmp://...", "stream-key", "broadcast-url");
}

stream->stopLiveStream();
bool isStreaming = stream->isInLiveStreamingMode();
```

`stopLiveStream()` ends the stream and `isInLiveStreamingMode()` reports its status. For status changes, implement `onLiveStreamStatusChanged()` in your delegate, the object holding your SDK callbacks.